**Code review: an MCP connector call ahead of a port and a platform move**

A teammate submitted this Python call, which uses the MCP connector (beta) so that Claude Opus 5.6 can reach tools on a remote MCP server:

```python
client.beta.messages.create(
    model="claude-opus-5-6", max_tokens=1024,
    betas=["mcp-client-2025-11-20"],
    mcp_servers=[{"type": "url", "url": "https://example/sse", "name": "example-mcp"}],
    tools=[{"type": "mcp_toolset", "mcp_server_name": "example-mcp"}],
    messages=messages,
)
```

**Shape: approved.** The call goes through the beta namespace, carries the required flag `mcp-client-2025-11-20`, and pairs the server with a toolset.

**Tool exposure.** The ticket says the assistant needs only two of the server's tools. An `mcp_toolset` accepts `default_config`, which applies to all tools, and `configs`, which overrides settings for single tools under their tool names. Please set `default_config` to `{"enabled": false}` for allowlist mode (`False` in Python) and put the overrides for the two tools in `configs`.

**Go port.** For the planned rewrite, use the typed constant `anthropic.AnthropicBetaMCPClient2025_11_20`. Avoid the older `...2025_04_04` constant, which is deprecated.

**Multi-turn use and deployment target.** This call will run in a chat loop. On Claude Opus 5.6 a change to the server's tools counts as a history edit, so a later request can return a 400. The beta that pins tool lists, `mcp-client-2026-09-15`, is available on the Claude API and Claude Models on Google Cloud (Anthropic managed). If we deploy anywhere else, the alternative is `thinking.block_binding.prefix_mismatch_behavior: "drop_block"` under the beta `thinking-binding-controls-2026-08-01`, provided that platform offers it. The setting drops whichever thinking blocks the change affects.